# How the developer portal confirms GitHub access

Plugins reach Anthropic's directory from GitHub repositories, through the developer portal at claude.ai/directory/manage. Before the portal carries out certain actions, it asks GitHub whether the submitter's connected account can push to the plugin's repository. Five actions trigger this check: creating a submission, submitting it, publishing the plugin, relisting it, and turning on auto-publish. When push access can't be confirmed, the action stops.

The account that counts is the GitHub account connected to claude.ai inside the Claude organization you are submitting from. Connections belong to one organization. Someone who linked GitHub while working in one Claude organization and then switches to another finds that the earlier link doesn't carry over.

A failed check produces one of two messages, each with its own remedy:

- **GitHub isn’t connected for this Claude organization**: select **Connect GitHub** in the message, connect the account, and try the action again.
- **The connected GitHub account can’t push to this repository**: ask an admin of the repository to give your GitHub account write access, then retry.

One step skips the check. Selecting **Validate**, which runs the directory's validation checks on the plugin, doesn't test push access when the repository is public. A developer can therefore see validation pass with no GitHub account connected, and meet the access check only when creating or submitting the submission. A passing validation on a public repository says nothing about whether the account has write access.